**I haven't set any disable variables, yet features are missing in Claude Code on Amazon Bedrock. I thought only env vars could block them.**

Environment variables are only one cause. Claude Code enables some features through feature flags fetched from Anthropic, and it also skips that fetch in these sessions:

- Sessions on a third-party provider, for example Amazon Bedrock, Claude Platform on AWS, Google Cloud's Agent Platform or Microsoft Foundry. The exception is when a host platform that embeds Claude Code sets `CLAUDE_CODE_PROVIDER_MANAGED_BY_HOST`.
- Claude apps gateway sessions.
- Sessions launched by the VS Code extension while the telemetry setting in VS Code is off.

Your Bedrock session matches the first case, so flag-gated features are unavailable there apart from the few that have their own provider exceptions.